**Freeing space for conversations on macOS**

When the browser profile's storage quota is exhausted in Excel, PowerPoint, or Word on macOS, Claude for M365 can drop one whole local store to make room for conversations. No saved conversation is harmed, since each carries a copy of the content involved. Leftovers from an earlier add-in version in that store are also cleared by routine actions such as opening a saved conversation, deleting all chats, or starting a new chat. The store in question is `claude-office-snipped-results`.